Error 2 (`Internal_Error`) is what the Zoom Video SDK returns when `subscribeWithView` is called inside the `onUserJoin` callback, according to the Zoom plugin's Windows video-rendering example in Anthropic's `knowledge-work-plugins` repository. The cause it gives is that the user's video is not ready. The example shows the failing pattern and marks it as wrong; the correct place to subscribe is `onUserVideoStatusChanged`.

```cpp
void onUserJoin(IZoomVideoSDKUserHelper* helper,
                IVideoSDKVector<IZoomVideoSDKUser*>* userList) override {
    for (int i = 0; i < userList->GetCount(); i++) {
        IZoomVideoSDKUser* user = userList->GetItem(i);
        // This returns Error 2 (Internal_Error) - video not ready!
        user->GetVideoCanvas()->subscribeWithView(hwnd, aspect, resolution);
    }
}
```